**Q: Our sandbox triggers a Claude Code routine owned by our parent company's org. They're on our trusted list, so that call can stay put, correct?**

Incorrect. The trusted organizations list in Claude Managed Agents (beta) lets another organization's API keys and access tokens work in your sandboxes, but two kinds of call are left out. One is a call that triggers a Claude Code routine in another organization, and that includes trusted ones such as your parent company. The other is any call that fails with a key from any organization.

Move both out of the `limited` sandbox. If the agent needs the result mid-session, use a narrow custom tool that your application runs and whose input it checks; if not, make the call from your own machine, CI or servers.